**Q: What exactly gets counted in `modelUsage` in the TypeScript Agent SDK? I need a breakdown by model.**

`modelUsage` on `SDKResultMessage`, the final `type: "result"` message, holds per-model totals keyed by model name. It counts every model call made through the query pipeline during the `query()` call: the main loop, subagents, and internal calls such as compaction and Workflow agents. Some helper calls outside that pipeline, such as token-counting requests, are excluded.

A call that resumes a session also counts the per-model totals restored from that session's earlier calls. In streaming-input sessions the totals are cumulative across turns, so read the latest result and don't add results together.

```typescript
if (message.type === "result") {
  for (const [modelName, totals] of Object.entries(message.modelUsage)) {
    console.log(modelName, totals);
  }
}
```